**Troubleshooting: Plugins API returns 400 `cmek_key_disabled` or `cmek_key_network_blocked`**

*Applies to:* Claude Enterprise organizations that use the Plugins API with a customer-managed encryption key (CMEK).

**Symptom.** A publishing pipeline that worked earlier now receives HTTP `400`, and the `error_code` is `cmek_key_disabled` or `cmek_key_network_blocked`.

**Cause.** Both codes mean the same thing for your request: the organization's customer-managed encryption key is unavailable.

**Requests that fail this way while the key is unavailable:**

* Creating a plugin: `POST /v1/organizations/plugins`
* Creating a version: `POST /v1/organizations/plugins/{plugin_id}/versions`
* Changing the served version, meaning the version members receive: `POST /v1/organizations/plugins/{plugin_id}`. This covers both rolling back and promoting.
* Downloading a version's files: `GET /v1/organizations/plugins/{plugin_id}/versions/{version}/content`

**A related failure on delete.** `DELETE /v1/organizations/plugins/{plugin_id}` can answer `400 cmek_key_disabled` when the plugin is in the library marketplace, the marketplace that the organization's first upload creates. In that case the plugin still exists. Its skills have to be withdrawn from claude.ai before deletion, and the withdrawal cannot happen without the key.

**If you see 503 instead.** The two `400` codes are not the only possible response. Uploads, served-version changes, downloads, deletes, and even reads and lists can return `503` while the key is unavailable. A `503` therefore does not rule out the key as the cause.

**Fix.** Restore the customer-managed encryption key. Doing so clears the `400` errors on uploads, downloads, and served-version changes, and it unblocks deletes of library marketplace plugins. After the key is back, resend the requests that failed, including any delete that returned `cmek_key_disabled`.